**Summary first, detail on demand**

A short summary in the inline card and the detailed view in fullscreen mode is an example of how an interface inside a Claude conversation can divide its content. Users see the simple version at first and meet the complex one only at the point where they need it. Claude's design guidelines for MCP Apps, which are interactive interfaces built by developers to show up in the conversation, call this principle "Reveal complexity progressively."